`DISABLE_AUTOUPDATER` is the environment variable that turns Claude Code plugin auto-update off for every marketplace at once. A marketplace is a catalog that Claude Code fetches plugins from. Administrators put the variable in the `env` block of managed settings, the policy that the organization's machines read:

```json
{
  "env": {
    "DISABLE_AUTOUPDATER": "1"
  }
}
```

The variable also stops Claude Code's own updates. Adding `"FORCE_AUTOUPDATE_PLUGINS": "1"` to the same block keeps plugin auto-update running while Claude Code's updates stay off. Plugins with a `command` source are outside the reach of `DISABLE_AUTOUPDATER`.